A developer on a small team works on a Mac laptop, while the team's build machines run Linux. She wants an AI agent's shell commands kept away from certain folders on both, and she asks whether the limits are real or just checked by the tool itself.

Anthropic Sandbox Runtime (srt), a research preview that restricts arbitrary processes without a container, enforces filesystem restrictions at the operating system level. On her Mac it runs commands through `sandbox-exec`, using Seatbelt profiles that it generates dynamically to specify which paths may be read and written. On the Linux machines it uses `bubblewrap` with bind mounts, marking each directory read-only or read-write according to the configuration. She installs it and prefixes a command:

```bash
npm install -g @anthropic-ai/sandbox-runtime
srt "cat README.md"
```